`state-policy/STATES.md` is a checklist file in the fraud-detection skill of the healthcare plugin, in Anthropic's anthropics/healthcare GitHub repository. Its title is "State Medicaid policy scrape — checklist", and it has one row per state. The file describes a loop. The loop picks the first row marked `[ ]`, discovers that state's policy index URL, scrapes links to policy PDFs in Chrome, and writes `<state>.json`, which is the state's fetch-reference source entry. It then flips the row's checkbox to `[x]`.